**Once tokens are cached, do other price adjustments stop applying to them?**

*Finance asked me to forecast spend. I assumed the cache rate is a flat final price that overrides things like data residency or long context pricing.*

That assumption would skew the forecast. Claude's prompt caching multipliers stack with other pricing modifiers instead of overriding them. Modifiers such as the Batch API discount, long context pricing and data residency apply together with the cache rate.

Model it as layers. The caching layer is 1.25 times base input for writes with a 5-minute lifetime, 2 times for writes with a 1-hour lifetime, and a read multiplier that varies by model (0.025x, 0.05x or the standard 0.1x). Any other modifier that your request qualifies for is applied along with it.